# Questions and answers: browsing marketplace plugins from the Claude Code CLI

**How do I see plugins I haven't installed?**

```bash
claude plugin list --json --available
```

Claude Code returns a single object, not an array, with two fields: `installed` and `available`.

**What does an `available` entry contain?**

Each has `pluginId` (`name@marketplace`), `name`, `marketplaceName`, and `source`, which is a string for a relative path and an object otherwise. The `description` and `version` appear when the marketplace entry has them, and `installCount` appears when Claude Code has a count for the plugin.

**Why is a plugin I installed listed as available?**

The list also covers plugins installed only for other projects. From Claude Code v2.1.349, such entries have `onlyInOtherProjects: true` and a companion field, `notInSettings`. The companion is `false` when some setting that applies in this project turns the plugin on or off, and `true` when none does.

**Does `version` mean the same thing in both arrays?**

No. In `available` it is the version the marketplace entry declares. In `installed` it is the version Claude Code computed at install for a marketplace install, and for other plugins the manifest's `version` or `unknown`.

**Which `scope` values appear in `installed`?**

Installs show `user`, `project`, `local`, or `managed`. Skills-directory plugins show `user` or `project`, built-in plugins `user` or `managed`, session-only plugins `session`, and plugins synced from claude.ai `synced`.

**Where are a plugin's MCP servers described?**

Look at the installed object. A marketplace-installed plugin with MCP servers has their definitions in `mcpServers`. On v2.1.335 or later, `mcpServerNamespace` supplies the `<plugin-name>` segment of names shaped `plugin:<plugin-name>:<server-name>`.